Update Google-Managed Data Controls, a beta Claude API endpoint, returns a `BetaGoogleManagedDataControls` object with a user profile's key and bucket settings for Claude on Google Cloud's Agent Platform. The example 200 response has six top-level fields: `type`, whose value is `"google_managed_data_controls"`, along with `user_profile_id`, `updated_at`, `bucket_label_value`, `cmek` and `storage`.

```json
{
  "bucket_label_value": "2f6d8c3a-91b4-4e57-8a0c-d5e1f7b3a924",
  "cmek": {
    "retired_keys": [
      {
        "expires_at": "2026-09-29T09:14:03Z",
        "external_key_id": "ekey_01SDCCSbTxrXDpWc1phhtcfK",
        "region": "us"
      }
    ],
    "type": "disabled"
  },
  "storage": {
    "retired_buckets": [],
    "type": "disabled"
  },
  "type": "google_managed_data_controls",
  "updated_at": "2026-08-30T09:14:03Z",
  "user_profile_id": "uprof_011CZkZCu8hGbp5mYRQgUmz9"
}
```